A bookkeeping service must tell its accountants what to expect during a repair at month's end: will the agent be down, and will ledgers in progress vanish? The repair is a reinstall of the sandbox Helm chart for self-hosted Claude Managed Agents, needed because GKE removed the Agent Sandbox `v1alpha1` API before the environment was switched.

The notice can promise an outage but no lost files from the reinstall itself. No session gets a sandbox until it's done. It erases Helm's history and keeps sandboxes, volumes, and network policies.

Start only after the cluster stops listing `v1alpha1`. The requirements of the `v1beta1` move apply as well: a server on the latest release, that release's archive with images pushed, Helm 3 or Helm 4.1.1 or later, cluster administrator rights, and automated sync turned off. A rehearsal on a staging cluster is advisable where one exists.